Stored credentials on a self-hosted Claude Managed Agents server can't outlive the key that encrypted them. An operator who has a single copy of that key and then deletes it, or writes a new value over it, loses those credentials. On Kubernetes, an entry for the key is mandatory in the Secret holding the server's keys, although an empty entry satisfies the requirement. That entry is named `CMA_STORE__CREDENTIALS_ENCRYPTION_KEY`, the environment variable for the setting `store.credentials_encryption_key`, which applies with `store.backend: postgres`.